The Leeward Product Management Toolkit, a plugin in the Claude marketplace on claude.com, names ten areas of product management work in its listing. In the listing's order, they are market research, competitive analysis, strategy, pricing, launch planning, PRDs (product requirements documents), sprint planning, OKRs (objectives and key results), stakeholder updates and adversarial review. The plugin addresses these areas with skills, commands and agents.